**Q: Doesn't automatic caching make manual breakpoints obsolete? We grade thousands of essays on the Claude API, one conversation per essay, same rubric in the system prompt.**

They're still needed for that shape. Automatic caching spreads its cost only within a single conversation, and used alone it can end up a pure surcharge. When many independent conversations share a static prefix, like your rubric, put an explicit `cache_control` breakpoint on it. The same advice applies when layers of the prefix change at different rates.

In Anthropic's cookbook worked example, one explicit breakpoint on the static system prefix roughly halved cost per task across a queue of independent tasks.

If a task becomes a multi-turn agent loop, combine the two: an explicit breakpoint on the static prefix, plus top-level automatic caching to cover the growing tail.